**System prompts and tool definitions as prompt caching candidates**

System prompts and tool definitions are excellent candidates for prompt caching in the Claude API, the feature that saves processing work for reuse by later requests. They rarely change between requests, and they are often where caching delivers the most benefit. To cache both, add a cache breakpoint to the last tool definition and another to the system prompt block, using this field in each place:

```json
"cache_control": {"type": "ephemeral"}
```